On Rashid's logistics team, Python code is expected to pass type checks. His tool definitions for the Claude API are plain dictionaries, and he wants to avoid type errors when he uses them with the API.

The Anthropic Python library provides the `ToolParam` type for better type checking of tool schemas, the dictionaries that give a tool's `name`, `description` and `input_schema`. Rashid imports it from `anthropic.types` and wraps each dictionary in it:

```python
from anthropic.types import ToolParam

get_current_datetime_schema = ToolParam({
    "name": "get_current_datetime",
    "description": "Returns the current date and time formatted according to the specified format",
    # ... rest of schema
})
```

`ToolParam` is not strictly necessary for functionality. It prevents type errors when the schema is used with Claude's API and makes the code more robust.